**The delegation tool appears under an older name**

At startup, Mei's research app checks whether its agent can hand a long, multi-step job to a helper. She searches the session's tool list for `Agent`, finds nothing, and wrongly shows users a "delegation unavailable" banner.

The tool is there. In the TypeScript Agent SDK, the built-in `Agent` tool launches a new agent to handle complex, multi-step tasks autonomously. It was previously named `Task`, and the old name survives in two places. First, `Task` is still accepted as an alias when the tool is available to the session. Second, the `tools` array in the `SDKSystemMessage` init message lists the tool as `Task` for backward compatibility.

Mei's check reads that init array, so she changes it to look for `Task`. The tool's input type, exported from `@anthropic-ai/claude-agent-sdk/sdk-tools`, is `AgentInput`.